A sprint board at an e-learning company has a one-hour ticket: "Point the essay-feedback service at the new URL." The service uses Claude on Amazon Bedrock and is moving to Claude Platform on AWS, where Anthropic rather than AWS operates the stack. The engineer assumes that keeping AWS request signing means little else moves.

SigV4, the AWS request-signing method, does remain supported. The surrounding integration changes in these areas:

- signing context
- base URL
- API format
- model IDs
- SDK client and package
- streaming format
- request headers
- region availability

Sign-up also provisions a new Anthropic organization. The real size of the ticket depends on the starting point. From `bedrock-mantle`, request bodies are already in Messages API format and streaming is already SSE. From `bedrock-runtime` (InvokeModel or Converse), request and response shapes need rewriting too. The estimate should begin by identifying which one the service uses.